Before a board meeting, a nonprofit director named Abdul needs to catch up on what staff have said in Slack about the volunteer scheduling change. He has ten minutes. For each conversation he wants to know where it took place, whom to ask about it, what was said and how recent it is.

The `find-discussions` command of the partner-built Slack plugin, found in Anthropic's knowledge-work-plugins repository, prescribes a layout that covers those questions. Claude is told to present the results organized by relevance. For each discussion found, it is to show four things:

- the channel name
- who started the discussion
- a brief summary of the conversation
- the date

With that layout, Abdul can see which discussions matter most to his topic, read the short summary of each, and note the channel and the person to follow up with.